A bookkeeper turned founder, Tomás, wants an agent that reads his team's project notes and checks customer payments. The notes sit behind a Notion login and the payments are reached with a Stripe API key, and he assumes both get wired the same way.

The interview guide in Anthropic's launch-your-agent skill treats them as two different cases in Claude Managed Agents. A SaaS product behind a login that has a remote MCP server, such as Slack, Linear, Notion or GitHub, needs three pieces: an `mcp_servers` entry, an `mcp_toolset`, and a credential of type `mcp_oauth` or `static_bearer` kept in a Vault, the store for credentials. That covers his Notion notes.

Any API or CLI keyed by an API key, such as Stripe, Airtable or a founder's own backend, maps instead to a Vault `environment_variable` credential, with host allowlisting set on the credential. His Stripe key goes there.